**Briefing for Security Leads: Controls in Anthropic's AI-Native SDLC Guidance**

**Background.** Anthropic's AI-native SDLC playbook is a blueprint for an enterprise software development lifecycle (SDLC) whose six stages (plan, design, build, test, deploy, maintain) are each fully enabled by AI, so that gains at one stage aren't bottlenecked by another. Governance and auditability were essential components of every step. The playbook came from Anthropic's own experience and its work with large, regulated enterprises. The follow-up of December 17, 2026, "The path to an AI-native SDLC: where and how to start", called it the most popular article on Claude.com and added the points below.

**Limits precede autonomy.** The follow-up advises setting limits on what agents can reach before giving them more autonomy. Claude Code's sandbox restricts where shell commands can write and which sites they can reach. Anthropic reports that in its internal use the sandbox cut permission prompts by 84%. Its engineers code on remote virtual machines, where agents can reach only an approved list of destinations.

**Deployment questions precede tool choice.** Some features depend on the provider, so organizations should learn whether teams use Claude directly or through a cloud provider, and identify what must stay in their network.

**Availability constraints.** Claude Ship, which includes Code Review, isn't available with Zero Data Retention, the HIPAA configuration or customer-managed encryption keys. It needs GitHub repositories and a Claude Team or Enterprise plan.

**Safeguards precede fewer approvals.** The authors want fewer human approvals on more changes to be a stated goal, and they reject as a misconception the idea that this adds risk. Guardrails that monitor changes, and AI such as code review that eases reviewer load, go in before approvals are reduced. Reviewers then concentrate on the riskiest changes, while lower-risk changes get lighter review as data supports it.